Employees at an architecture firm keep asking Leo, the IT coordinator, why some of their Claude requests are rejected, and he wants to know whether the error gives them any explanation. The firm uses Inference hooks, which send prompts to the organization's own endpoint for a verdict. Leo can check with the Claude Compliance API's `GET /v1/compliance/organizations/{organization_id}/settings`.

Inside the `inference_hooks_configuration` value, the boolean `deny_message_enabled` says whether the blocked prompt message is turned on. When it is true, text is added to the error shown for a denied request: the administrator's message, or a default when none is configured. So a true value does not prove a custom message exists. The message itself is never returned, and the configuration appears only while `inference_hooks_enabled` is true and an endpoint has been saved.